**Q: Hi! New to agent teams. In the Claude Cookbook notebook about latency and budgets, how does the lead start its helpers, and does it get stuck until they're done?**

The lead calls `create_subagents`, and it does not get stuck: the tool returns immediately with the helpers' ids while they work in parallel. In the Python recipe "Multi-agent teams under latency pressure and budgets", two parameters are required:

```python
{
    "base_instruction": {"type": "string"},
    "per_helper_instructions": {
        "type": "array",
        "items": {"type": "string"},
        "minItems": 1,
        "maxItems": MAX_HELPERS,
    },
}
```

Each helper receives the shared `base_instruction` plus its own entry from `per_helper_instructions`. It has the same task tools as the agent that spawned it, and it reports its findings back when it finishes. `MAX_HELPERS`, set to 4, is a cost guard that caps concurrently running helpers.